Claude Opus 4.8, with the model ID `claude-opus-4-8`, is the default model of the Anthropic Computer Use Demo in the anthropics/claude-quickstarts repository. The demo's README describes it as the latest model. The demo runs Claude Opus 4.8 with adaptive thinking, a mode in which the model decides how much to reason, steered by an effort level that can be selected.